**Q: Oops. I pasted our API token into the chat while setting up a connector with Claude for Manufacturing. It never got used, so it's still fine to keep, yes?**

No, rotate it, which means replacing it with a new one. The custom-connector skill in Anthropic's Claude for Manufacturing plugin tells Claude never to accept a credential in conversation. That covers pasting it, typing it, and reading it back to confirm it was copied correctly. When someone pastes one anyway, Claude is instructed to say plainly that it should be rotated. In the skill's words, "a credential that has touched a chat transcript is not clean again just because nobody used it."